A sales director at a furniture wholesaler notices that Claude has started turning up in calls with suppliers, though it used to appear only in internal ones. He asks the company's administrator when that became allowed.

The administrator can answer from the Claude Compliance API. In the results of `GET /v1/compliance/activities`, organization setting changes appear as `ClaudeOrganizationSettingsUpdated` activities, each with an `updates` array. The entry to look for has the type `claude_meetings_external_guests_enabled`. It records a change to the Claude Meetings setting that lets Claude join meetings that include people from outside the organization.

```json
{
  "type": "claude_meetings_external_guests_enabled",
  "previous_value": false,
  "current_value": true
}
```

Both `current_value` and `previous_value` are optional booleans that may also be null. The activity's optional `created_at` field gives the director his date.